In the `modernize-transform` command of Anthropic's Code Modernization plugin, `MODERNIZATION_BRIEF.md` is binding whenever it exists. Claude is told to find the phase whose `Command:` is this command and whose `Modules:` include the module being rewritten, then to follow that phase's scope, entry criteria, exit criteria and any edits the user made. An unmet entry criterion becomes the next step: Claude meets it and never re-plans around it. If no phase covers the module, Claude stops and asks which phase this is.